`self.metadata` in the Python class `SummaryIndexedVectorDB` holds the complete chunk items loaded from the data file, not a subset of their fields. The class appears in the Claude Cookbook retrieval augmented generation (RAG) guide published July 2, 2024. Since each item is kept whole, every search result exposes the chunk's heading, original text and Claude-generated summary under its `metadata` key.

```python
self.metadata = data  # Store the entire item as metadata
```